**Letting Claude call AWS without a permanent access key**

Sofia, a site reliability engineer, wants Claude to answer on-call questions in Slack by calling AWS APIs. Her first idea was to mint a permanent access key for it, but she prefers to manage permissions through a role, as she does for everything else.

She should choose the **AWS role** connection type in Claude Tag's Federated agent access. It's the option for when Claude should call AWS APIs under a role you govern with IAM. Anthropic signs a short-lived identity token for Claude's agent identity, and AWS accepts it through an IAM OIDC identity provider. AWS then issues temporary credentials for a role whose trust policy names Anthropic's issuer and Sofia's organization.

Naming the organization is required. All Claude Tag organizations' AWS tokens share one issuer and one audience, so the subject is what identifies hers.